# Questions and Answers: Refining a Design in Claude Design

In Claude Design, Claude generates a design on a canvas beside the conversation. That first generation is a starting point, and there are three ways to change it.

**When is chat the right tool?**
Chat suits broad or structural changes, new sections, and anything that needs explanation or context. Examples include "Make the color scheme darker and more minimal" and "Add a settings panel on the right side."

**What is an inline comment, and when does it help?**
You click a specific part of the canvas and ask for a change to that part. Comments fit targeted, component-level requests such as "Change this to a dropdown instead of radio buttons" or "Use the primary brand color here." Pointing at the element is faster than explaining its location in chat.

**Can I change something without asking Claude?**
Yes. Layout controls on the canvas let you drag, resize and align elements directly. Direct editing is best for quick visual and aesthetic changes.

**I left a comment and nothing happened. What now?**
Comments can occasionally disappear before Claude reads them, which is a known intermittent issue. Paste the same feedback into the chat instead.

**Is chat only for giving instructions?**
No. You can ask Claude to show 2–3 alternative layouts for a page, explain why it made certain design decisions, suggest improvements, or review the design for accessibility.

**How would I handle three changes at once?**
Suppose a page needs a new pricing section, tighter spacing in one card, and a slightly larger image. Request the section in chat, comment on the card, and resize the image on the canvas.